**Five tunnel clients connected fine, so is the cap real? (Claude Enterprise MCP tunnels)**

*We scaled our tunnel stack to five pods and all of them came up. Can I leave it that way?*

Scale down. A successful first connection proves little, because above 4 a tunnel client can connect initially and then be refused at a later reconnection. A Claude Enterprise MCP tunnel allows 4 tunnel clients at a time, where each pod or host running the tunnel stack counts as one client. The number to actually run is three at most, totaled across all clusters and hosts that serve the tunnel. That margin matters because a change can add one more client, which would take a four-client deployment past the limit.